**Q: Say an Anthropic employee wants to join a nonprofit board. What do they submit, and who makes the call?**

They fill out the Outside Business Activity Request Form, giving their department, their manager, and a description of the proposed activity. Claude then analyzes the submission against Anthropic's conflict-of-interest (COI) policy framework and sends a recommendation to lawyers via Slack for approval. Claude's part is the analysis and the recommendation, and the approval belongs to the lawyers. The same form serves employees who want to consult, according to Anthropic's guide "How Anthropic's Legal team uses Claude."